The ⋮ menu on scheduled tasks in the Cowork sidebar arrived with Claude Desktop v1.26832.0 on 2026-08-06. Among its items was Mark as unread, which applies to the task's latest run. That version also added a confirmation to Cowork before a link in a live artifact opens in the browser, and the confirmation included a per-site "Don't ask again" option.